Suppose one computer use integration runs Claude Fable 5.2 on both Amazon Bedrock and the Claude API, and only the Claude API requests come back with a 400. The tool version explains the split when the requests declare `computer_20251124`: Claude Fable 5.2 returns a 400 for that earlier tool everywhere except Amazon Bedrock. The replacement to declare is `computer_toolset_20260801`.